# Support Briefing: Three Join Failures in Zoom Meeting SDK Web Apps

This briefing is for engineers who triage failed joins in apps built on the Zoom Meeting SDK for Web. The causes and fixes are those listed by the Zoom plugin's error reference in Anthropic's knowledge-work-plugins repository.

**3001 or 3610: look at the meeting.** Both codes mean "Meeting does not exist". Check whether the meeting number was mistyped and whether the meeting was deleted. Confusion between Meeting ID and Meeting Number is the third common cause, although the two are the same: the ID comes from the API, and the number is shown in the client.

**3712: look at the signature.** The message is "Signature is invalid", and there are four debugging steps. Verify the app's SDK Key and Secret in the Zoom Marketplace. Review the code that generates the signature. Confirm that the server's clock is accurate through NTP sync. Finally, test with Zoom's official auth-endpoint-sample, hosted at github.com/zoom/meetingsdk-auth-endpoint-sample.

**4011: look at the account boundary.** A cross-account join was blocked because the app is not published on the Zoom Marketplace and tried to join a meeting outside its own account. Publishing the app on the Marketplace is one solution. The alternatives are to restrict the app to meetings within the account or to authorize the join with an OBF token, also called an App Privilege Token.